CI for the Anthropic TypeScript SDK's ecosystem tests has one job for each Node major plus a single job for everything else, defined in `.github/workflows/ecosystem-tests.yml`. No project falls into both kinds of job and none is left out, because the dividing line is one `project.json` field: `perNodeVersion`. Projects with that field set are selected by passing `--only node` to `pnpm test:ecosystem` in the per-major jobs, while the remaining job selects the rest with `--only non-node`.